User profiles on Claude Platform, which identify the end customer behind an API request, gained two fields on October 21, 2026: `enforcement_status` and `enforcement_actions`. They showed whether Anthropic had restricted or banned that end customer. Anthropic also added a filter for listing profiles:

```
enforcement_status[]
```

Listing with this filter was the way to find the profiles with an open restriction or ban.